An operations manager at a travel company hears complaints from agents who use an in-house app inside Zoom Contact Center. Notes meant for one traveller are showing up against another, and the agents are fed up. She asks the engineering team why this happens.

The Zoom plugin for Claude, part of Anthropic's knowledge-work-plugins repository, explains the cause in its guide "Contact Center App Lifecycle and Context Switching." Agents can switch between active engagements, and the app instance may remain alive while the visible context changes underneath it. The app does not necessarily start fresh for each engagement. According to the guide, when state is global rather than engagement-scoped, data corruption and agent frustration follow.

The remedy the guide points to is scoping state to each engagement, storing drafts and workflow state by `engagementId`, so that one engagement's data stays apart from another's.